Payment, ordering and anything irreversible are examples of actions that AI agents must not be given when a web page is made ready for them. A build plan for a public HTTPS page can set such actions apart from the tools to keep or add. In the plan produced by WebMCP Evaluator, a plugin in the Claude marketplace, the part that names them is called the "Do-not-expose list."